# Comparing List and Get Endpoints in the Beta Claude API

Several resources in the beta Claude API pair a list endpoint with an endpoint that reads one record by ID. All of the endpoints in this table use `GET`.

| Resource | List | Read one |
|---|---|---|
| Tunnels | `/v1/tunnels` | `/v1/tunnels/{tunnel_id}` |
| Tunnel certificates | `/v1/tunnels/{tunnel_id}/certificates` | `/v1/tunnels/{tunnel_id}/certificates/{certificate_id}` |
| Review cases | `/v1/compliance/review/cases` | `/v1/compliance/review/cases/{case_id}` |
| Review notices | `/v1/compliance/review/notices` | `/v1/compliance/review/notices/{notice_id}` |
| API keys | `/v1/organizations/api_keys` | `/v1/organizations/api_keys/{api_key_id}` |

The paths follow one pattern, but the conditions differ. Tunnels and tunnel certificates belong to the Tunnels API, a research preview that may change without a deprecation period. Each of their endpoints needs the `anthropic-beta: mcp-tunnels-2026-06-22` header. The certificate list shares its path with Create Tunnel Certificate, which uses `POST`.

Both review lists are ordered newest first by default and span the organizations that the API key can reach. They differ in what they include. List Review Cases returns closed cases along with open ones unless `status` is set. List Review Notices, which lists Anthropic's notices to those organizations, leaves out any notice whose `case_ids` include a case that the API key cannot read.

For API keys, the single-record endpoint is Retrieve API Key (Admin API). It retrieves information about one key in the organization, found by its ID, and it requires an Admin API key.